**`compaction_control` support in C#, Go, Java and PHP**

`compaction_control` is the tool runner option for client-side compaction, a beta feature in which the SDK summarizes a Claude conversation and replaces its history. None of the C#, Go, Java or PHP SDKs supports it, even though each of them includes a tool runner. In these four languages the alternative is server-side compaction at a token threshold. It works with their tool runners when the `compact_20260112` edit is passed in the request's `context_management` parameter.